**Moving flags off PostHog, Eppo, Statsig or Optimizely**

A team that keeps its feature flags in PostHog, Eppo, Statsig or Optimizely and wants them in Spotify Confidence can carry out the move from Claude Code. Each of those four platforms has a dedicated migration skill for the job. The four skills are part of the Confidence plugin, which is listed in the Claude plugin marketplace.